For a holiday promotion, a toy store's gift-finder bot gets a new workspace on Claude Platform on AWS, and the developer spots last year's Amazon S3 bucket in the storage list, marked **Draining**. Its IAM roles were removed months ago. The developer figures the Claude Console would reject the bucket if it were unusable.

That assumption fails here. With customer-owned storage for Enterprise Frontier Safeguards (EFS), which is in beta, Anthropic doesn't check a **Draining** bucket before the save on Claude Platform on AWS, or when the roles have fixed names. The save can succeed while Anthropic can't write to the bucket.

The roles must be back before the bucket is selected. With Terraform, a later apply recreates them. With CloudFormation, redeploying the template doesn't restore access, so the developer contacts the Anthropic account team first.